Moving a self-hosted Claude Managed Agents server to Claude Models on Google Cloud (Google managed) adds a policy task if you want sessions reviewed for risky acts. Your `constraints/vertexai.allowedPartnerModelFeatures` organization policy has to allow this value:

```
publishers/anthropic/models/claude-haiku-5-5:structured_outputs
```

The feature that needs it is risk detection. It also works with the Claude API, Amazon Bedrock and Microsoft Foundry as the inference provider. Foundry has its own condition: where the deployment is named differently from the model ID, that ID has to be mapped.